A cloud engineer at a retailer runs Claude Desktop against Bedrock. Her team installs the AWS command-line tool in its own folder on every laptop, and she wants to tell the app exactly where that program lives.

The managed key `inferenceBedrockAwsCliPath` sets the AWS CLI path. It is a string, and Claude Desktop v1.13576.0 (2026-06-16) added it. In an MDM deployment, where settings arrive by plist or registry, she uses that name. In JSON, for a local file or bootstrap remote configuration, the value goes at `inference.awsEnv.awsCliPath`. It belongs under `awsEnv`, not under `credential`. With her team's install location, the JSON reads:

```json
{
  "inference": {
    "awsEnv": {
      "awsCliPath": "/opt/tools/aws"
    }
  }
}
```

Laptops need v1.13576.0 or later, because the key first appeared in that release.